**Logging out can reset your approval of Claude Code delivered settings**

Running `claude auth logout` or `/logout` removes the cached copy of an organization's server-managed settings. Where the user's approval is kept alongside that copy, Claude Code presents the security approval dialog once more afterward, just as it does when the approval-requiring settings are changed. Approval is tied to the cache when the fetch uses a credential other than a saved claude.ai login, the keyless Console sign-in or a Claude apps gateway sign-in, for instance an API key or `CLAUDE_CODE_OAUTH_TOKEN`.